A location that nobody has walked yet must not look clear on a nonconformance report (NCR). The claude-for-manufacturing plugin's NCR contract ranks that case as the most dangerous sort of containment entry, and it refuses to let a zero quantity stand in for it. A count of zero is written `qty: 0`, while the lack of verification has its own marker on the containment entry, `checked: false`.